**Group paths in `local_execution_settings_changed`**

`local_execution_settings_changed`, on the Compliance API's `claude_desktop_deployment_configuration_updated` activity (`GET /v1/compliance/activities`), also reports two group-related settings of the Claude Desktop deployment configuration. The path `group_settings["<group id>"].mcp.managedServers` marks a change to which managed MCP servers a group's members are given, and `group_settings.entries` marks a change to the groups' priority order. Only paths are given, never values.

```json
{
  "local_execution_settings_changed": [
    "group_settings[\"<group id>\"].mcp.managedServers",
    "group_settings.entries"
  ]
}
```